Retiring an MCP tunnel setup token in Claude Enterprise takes two actions when a Helm install stored it. First, the stored copy is removed from the cluster, and then an Owner revokes the token itself on the tunnel's page, under **Setup tokens**, since removing the copy leaves the token valid. On Docker Compose, the first action doesn't apply. The copy is the `tunnel-setup` Secret, deleted as follows, with your own install name replacing `mcp-tunnel` where it differs:

```bash
kubectl -n mcp-tunnel delete secret tunnel-setup
```